**How many rounds of prompt rewriting are actually worth it when I'm trying to make my Claude app cheaper?**

*I have an eval and I'm migrating to a current Claude model. Do the savings keep coming if I keep editing the prompt?*

Expect the gains early. In an eval-driven cost-reduction search for a Claude-powered app, where the goal is lower cost at equal or better quality, the wins from prompt editing come in rounds 1-2. A round here means revising the prompt and scoring the revision on your eval. Later rounds are unlikely to add savings, so put your strongest ideas first, such as removing instructions that trigger redundant lookups or unneeded tool calls. This pattern reflects measured behavior on representative benchmark evals, so re-measure it on your own eval.